A spreadsheet add-on lets users pick a Claude model from a dropdown and shows a "run calculations" button only where the model can run scripts. The developer reads a capability flag from the Models API to decide, and she chose the top-level `capabilities.code_execution` because of its name.

That field answers a different question. To learn whether a model accepts the Claude API code execution tool before sending a request, she should read `capabilities.server_tools.code_execution.supported` from the Models API.

The top-level `capabilities.code_execution` value reports whether code running in the tool can call the request's other tools, as in programmatic tool calling. The two questions can have different answers. Claude Haiku 4.5, for instance, accepts the code execution tool but lacks programmatic tool calling. Her button only needs Claude to run commands in the sandbox, so it should depend on `capabilities.server_tools.code_execution.supported`.